# Memo to the front-end team: the agent's status messages on Claude Sonnet 5.6

Our Messages API agent is moving to Claude Sonnet 5.6, and the transcript panel needs work.

**What moves.** Progress updates are the notes that the model writes between tool calls. Claude Sonnet 5, Sonnet 4.6, Sonnet 4.5, Sonnet 4, Haiku 5.5 and Haiku 4.5 return them in `text` blocks. Claude Sonnet 5.6 puts any update longer than a sentence or two in a `thinking` block, and those blocks have no text by default, so the panel would stop showing such updates. A panel fed by Claude Sonnet 5.5 with `between_tools` loses its updates as well.

**What the back end will request.** It sets `display` in the thinking configuration (`display_` in Ruby, `Display` in C# and Go). There are two candidates:

| Value | What arrives | Beta header |
| --- | --- | --- |
| `"updates"` | Only a summary of each progress update | Requires `thinking-display-updates-2026-08-18` |
| `"summarized"` | Reasoning summaries plus progress updates | None listed |

The prompt can also ask the model for progress updates.

**What the panel must do.**

- Branch on each block's `type`. Never assume that the first block is text, because any Claude Sonnet 5.6 response can open with `thinking` blocks, and code that reads `content[0].text` breaks then.
- Render `text` blocks and non-empty `thinking` blocks in the order that they arrive.
- Skip empty `thinking` blocks on screen only. The tool-use loop still has to send every `thinking` block back unchanged, empty ones included, so don't let the display filter touch the stored history.